Under current Netlify conventions, environment variables are read with the following call:

```js
Netlify.env.get()
```

Functions follow the v2 form, and projects built with Vite, Astro, Next.js or TanStack use framework-aware adapters. These are the conventions stressed by a Claude Code plugin that gives Claude knowledge of the Netlify platform, according to its listing on the Claude plugin marketplace. The plugin's name is Netlify Skills.